Nobody has to start a scan by hand for changing code to be checked: that is the change Anthropic described in a changelog entry of October 21, 2026. Repositories are followed as their code changes, and each finding from a scan is tracked up to the point when it has been fixed. The product that gained this behavior, in a beta release, is Claude Security.